**Troubleshooting a hand-written agent loop (Claude API, Python SDK)**

An agent loop calls `client.messages.create` repeatedly, runs the tools that Claude requests, and inspects `response.stop_reason` to decide whether to continue. The entries below cover three things to check when it misbehaves.

**The loop never exits and charges keep growing.** Look for code that handles only `end_turn` and `tool_use`. When a reply is truncated at `max_tokens`, such code appends nothing to `messages`, so the next iteration submits the same request, and you pay for it every time. The fix is a catch-all branch, which also covers other stop reasons such as `refusal`:

```python
else:
    print(f"Stopped early: {response.stop_reason}")
    break
```

**Claude asks for a tool, but nothing runs.** A `tool_use` stop reason is a request, and your code has to carry it out. Confirm that the handler iterates over `response.content`, selects every block where `block.type == "tool_use"`, and calls your tool function with `block.name` and `block.input`. Each output must be packaged with the ID of the block that asked for it:

```python
{"type": "tool_result", "tool_use_id": block.id, "content": result}
```

**The run finishes, but no answer is printed.** On `end_turn`, the final answer sits in the text blocks of `response.content`. Loop over the content, take `block.text` wherever `block.type == "text"`, and break afterward:

```python
if response.stop_reason == "end_turn":
    for block in response.content:
        if block.type == "text":
            print(block.text)
    break
```

If the catch-all branch printed a "Stopped early" line, the run ended on a stop reason other than `end_turn`, and this text-printing branch was never reached.